A site reliability engineer, Deng, comes back to a repository after a few weeks. Claude Code's replies include explanation blocks he doesn't remember asking for, and today he just wants results first.

The likely cause is an output style, the instructions that set tone and format for every response in a Claude Code session. On Claude Code v2.1.269 or later, he can check by running the command with no argument, which lists the styles available to pick and marks the current one:

```text
/output-style
```

To switch, he adds the style's name in the form `/output-style <style>`:

```text
/output-style concise
```

The built-in Concise style leads with the result and leaves out preamble, narration, and recaps. It takes effect with his next message, and the choice is saved to `.claude/settings.local.json` at the local project level.